**`confirm` and the policies the SDK enforces**

`confirm` is the callable that gates consequential members, meaning toolset actions with real effects, in Claude's browser toolset (beta, Python and TypeScript SDKs). It is one of three safety steps, out of six, that the SDK applies using what you pass in. The second is the URL policy, which should refuse every `navigate` URL the task doesn't need. The third confines uploads and downloads, or you can leave uploads off. The other three steps belong to your driver and deployment.